**Claude Code plugin hooks that break on paths with spaces**

When a plugin's path has a space in it, a shell-form hook that writes `${CLAUDE_PLUGIN_ROOT}` without quotes breaks. Claude Code 2.1.281, released September 23, 2026, helped with this from two sides. If a plugin's hook failed, the error message now said which plugin was responsible. Authors could also catch the quoting mistake with a check, because an unquoted `${CLAUDE_PLUGIN_ROOT}` in a shell-form hook now produced a warning. That warning came from this command:

```bash
claude plugin validate
```